The keep-the-last-three pattern for threshold compaction (beta, `compact_20260112` edit) on the Claude API rebuilds the message list from the `compaction` block and the three newest messages. With async tools, two checks come first at every compaction. Was a call still running at the block? Does one of those three messages hold a `tool_result` for a call made before them? If either is true, keep the list, append the response, and continue the request. Locate the block in the content, not through `stop_reason`. In Python, where `needs_original_messages` is your result for the two checks:

```python
has_block = any(b.type == "compaction" for b in response.content)
if has_block and needs_original_messages:
    messages.append({"role": "assistant", "content": response.content})
```